**Why a quote request costs two API calls**

One customer message that triggers a tool leads to two Claude API requests in Anthropic's Python insurance chatbot. The first ends with Claude asking for the tool. After the application adds the output to the history as a `tool_result` message, it sends the longer history with unchanged `system` and `tools` values. The customer sees the text of this later response, which is also stored:

```python
self.session_state.messages.append(
    {"role": "assistant", "content": response_text}
)
return response_text
```

That later request is the follow-up `messages.create` call.